Proof that an agent really removed a bug comes from a test that predates the fix and was beyond the agent's power to rewrite. Getting such a test takes several steps before any repair begins: Claude turns the bug into a test, the test is run, its failure is confirmed to have the cause the engineer expects, and it is committed. The request to make it pass follows, with the test itself off limits. This reasoning and sequence are Anthropic's, given in the AI-native SDLC playbook (August 21, 2026) as writing the failing test first.